A firmware team asks Claude for builds in their Claude Tag channel, and the work stalls because the compiler they depend on isn't among the tools that come pre-installed in cloud sessions. They want it to be ready from the start.

A shared cloud environment solves this. It is an environment that an Owner on a Team or Enterprise plan makes available to the whole organization, and it can include a setup script, which runs before Claude starts working. The Owner creates one on the **Cloud environments** page in admin settings and writes a setup script that installs the missing toolchain.

The channel then has to be pointed at that environment. The Owner can either make it the organization's default environment at claude.ai/admin-settings/claude-code or pin it to the channel in the Claude Tag admin settings.